**Q: I figured memory stores were read-only unless I granted write access. True for Claude Managed Agents?**

The default is the opposite: a memory store in Claude Managed Agents (beta) attaches as `read_write`. That matters because later sessions read whatever was saved as trusted memory. Picture an agent that reads webpages or emails, text that people outside your team can write. If that text leads the agent to save something to the store, future sessions will take it as trusted. So for any agent that reads untrusted input, attach the store as `read_only`, and keep `read_write` only when the agent must write to it.